The memory store and the GitHub repo mount are two extensions suggested for the Chat SDK × Claude Managed Agents quickstart, and both are declared under `resources`. A memory store, passed on `sessions.create`, lets the analyst remember the user's interests and past briefs across sessions. A GitHub repo mount lets it research an open-source repo from the inside.

```
resources: [{type: "memory_store", ...}]
resources: [{type: "github_repository", ...}]
```